While debugging a translation workflow, Diego inspects the definition of one helper agent and searches it for the list of fellow helpers. The list is not there, and he wonders whether the response is incomplete.

The response is complete. In Claude Managed Agents on Amazon Bedrock (beta), a coordinator agent may spawn other agents as session threads. The resolved definition for a single thread is a `BetaManagedAgentsBedrockSessionThreadAgent`, a snapshot of the agent taken at thread creation time. It holds `id`, `name`, `description`, `model`, `system`, `mcp_servers`, `skills` and `tools`, plus `version`, the agent version the snapshot came from.

The multiagent roster is not repeated in that snapshot. Diego reads it from the session's own `agent`, where `multiagent.agents` lists the definitions the coordinator may spawn, and he uses the thread agent's `version` to identify the snapshot.